The upgrade test and the effort sweep are the two starting points for trading cost against intelligence on Claude Platform. If the model in use has a newer version, test that upgrade on your own tasks first, because a newer model can raise or lower cost per task. If it has none, begin with an effort sweep, which means trying different effort levels on the current model.